While reviewing a batch of bracket designs ranked by weight, a design lead notices that one version has no mass listed and asks why it doesn't just show 0. The blank is deliberate. In Anthropic's Claude for Manufacturing plugin, the design-space-explore skill, which generates variants of an existing Autodesk Fusion model, follows this rule: "A property the model could not compute is absent, not zero." A variant with no mass reading is unmeasured, not massless. The distinction matters for ranking. On a lower-is-better weight criterion, a zero would beat every real measurement and win outright, putting an unmeasured part at the top of the comparison. Claude therefore leaves the property absent, so the lead can see that the reading is missing.